To catch blind spots before others read a document, it can be tested on a fresh Claude that has been given no context. That check, called Reader Testing, is the last of three stages. It follows Context Gathering, where the user supplies all relevant context and Claude asks clarifying questions, and Refinement & Structure, where brainstorming and editing build up the sections iteratively. These stages make up the workflow of doc-coauthoring, a skill in Anthropic's anthropics/skills repository that casts Claude as an active guide throughout.